A Claude Code plugin that needs configuration from its user can ask for it at the moment the plugin is enabled. Where an option carries `sensitive: true`, the value goes into the keychain on macOS or into a protected credentials file elsewhere. This capability became available externally in Claude Code 2.1.83, and it is known as plugin options, or `manifest.userConfig`.